`gsc-api-access-and-revocation` is a skill included in GSC (Search Console) Optimizer - Automations.app, a plugin in the Claude marketplace. Its listed job is to review five aspects of access to Google Search Console (GSC): OAuth scopes, property permissions, grant isolation, revocation and allowlists of authorized read operations. The listing recommends it when designing or troubleshooting a GSC API or MCP (Model Context Protocol) connector.